**Who was active yesterday**

The morning after a company-wide Claude onboarding session, a training coordinator at an engineering firm wonders which colleagues did anything with Claude once the session ended. A company total would hide the individuals he wants to follow up with.

List User Activity, an endpoint in the Claude API's organization Analytics API, reports at the level of the person:

```
GET /v1/organizations/analytics/users
```

The endpoint returns per-user activity for a given day, so he asks about the day of the session. It uses cursor-based pagination, meaning the results arrive in pages and a cursor marks where the next page picks up. His script therefore follows the cursor until the list is finished, because the first page may hold only some of the users. For an organization-wide view across several dates, `GET /v1/organizations/analytics/summaries` covers a date range.